**The services my agent needs have no public address. Can Claude Managed Agents still run commands against them?**

Yes, with a self-hosted sandbox. In Claude Managed Agents (beta), that option has you run a worker, a program that executes tool calls on your infrastructure. The agent's bash and file tools, along with any custom tools the worker serves, then run inside your network, where they can reach internal services that aren't publicly routable.

MCP servers are an exception, since Anthropic connects to those and your worker does not.

A self-hosted sandbox also fits a related case: an agent that must run under your organization's own compliance and audit controls. The tools execute on hosts that you configure, log, and audit.